**The Guest Mode example in the Zoom plugin**

The Guest Mode example is a file named `examples/guest-mode.md` inside the `zoom-apps-sdk` skill of the Zoom plugin. That plugin sits in the `partner-built` folder of Anthropic's `knowledge-work-plugins` repository on GitHub, and it is a Claude plugin for planning, building and debugging Zoom integrations. The example covers one situation: a meeting participant opens a Zoom App while unauthenticated and without having authorized that app. Its full path in the repository is `partner-built/zoom-plugin/skills/zoom-apps-sdk/examples/guest-mode.md`.